Plan for a rebuild when an application with, say, four agents, two skills, a set of vault credentials, and a memory store leaves the hosted Claude Managed Agents service. Each of those has to be created again, and the client needs the new IDs. Past sessions can't be brought along. The reason is the separate database of a self-hosted Claude Managed Agents server: it begins empty and accepts no import of hosted resources or sessions.